When a measurement brief for Amazon Marketing Cloud (AMC) is needed, the Claude marketplace plugin Amazon Ads Optimizer – Automations.app includes a skill for designing it. The briefs are described in the plugin's listing as privacy-safe, and they are built from aggregate outputs that are authorized and from datasets that are known. Among the plugin's 12 skills, this one is named `amazon-ads-amc-measurement`.